**Q: Before I hit Verify on my CMEK key, is there anything Anthropic-specific the key needs on it?**

Yes: your Anthropic organization ID, which ties the key to your organization. For customer-managed encryption keys (CMEK), the place it goes depends on your key management service (KMS). It is a key policy condition, a label, or a tag, and the setup page for your KMS shows which. A key without the ID fails Anthropic's check when you click **Verify**, or **Add** if you are on Claude Enterprise. Claude Platform on AWS is the exception, because there the key policy names your AWS account instead of the organization ID.